Nathan Baschez, founder of the AI-powered writing platform Lex, contrasted access to editing before and after AI in Anthropic's case study of his company, which uses Claude. He said, "Before AI, very few people had access to a good editor. Now, anyone can have instant access to high-quality writing assistance."